Trying to make a podcast show-notes generator cheaper, a developer notices that the cost computed from his eval results is lower than what the runs really consumed. His runner reruns any episode that fails and overwrites the earlier record, so the first call's tokens vanish.

The `/claude-api hillclimb` flow, which iterates on a Claude-powered app against a fixed eval to move quality, cost or latency, raises this at its first step. It asks whether the runner retries failed cases and, if so, which attempt's grade, transcript and `usage` (input, output and cache token counts) land in the results.

Retry attempts must also show up in cost accounting instead of being silently absorbed. An episode that took three calls has to be charged for all three. He should find out what his runner keeps, then make it count the `usage` of every attempt.